Run with `--format jsonl`, `ant beta:sessions:events stream` writes each event of a Claude Managed Agents session to stdout as it arrives. That makes it the `ant` CLI's command for watching a session while it runs. It takes the session's ID in `--session-id`:

```bash
ant beta:sessions:events stream --session-id session_01JZCh78XvmxJjiXVy3oSi7K --format jsonl
```

Its neighbor, `ant beta:sessions:events list`, serves a later moment: reading the messages once the agent has replied.